**A colleague told me `the hook failed` is gone in current Claude Code. I'm past v2.1.329 and just saw it. How?**

Your colleague is mostly right, with one exception. The error shows up on versions before v2.1.329, but later versions can still show it after you turn off feature-flag fetching during a session. In Code Mode, the experimental feature where Claude writes JavaScript that makes tool calls, `the hook failed` means your `PreToolUse` hook failed on a call made from code, for example because the hook couldn't start. It gave no decision, and the call was refused. Look for the failure in Claude Code's debug log and fix the cause.